**Q: I don't own a credit card, only a debit card. I assumed Claude was credit-card only. Am I out of luck?**

You can use your debit card. Anthropic accepts both credit cards and debit cards for all Claude purchases, so a credit card isn't required. A debit card can still be declined for the same common reasons as any card: its billing address and origin country need to be supported billing locations, the billing address has to match what your bank has on file, and the card needs sufficient funds to cover the total amount of the purchase.